Ahead of tax season planning, the operations lead of a bookkeeping assistant opens an old capacity document. It lists separate ceilings for each Claude model family under a tier name that she can no longer find, and she wonders whether she missed an upgrade form.

There was nothing to file. On June 26, 2026, Anthropic raised rate limits across the Claude API and consolidated the usage tiers into three: Start, Build and Scale. Rate limits for Claude Sonnet and Claude Haiku were lifted to match Claude Opus at every usage tier. Most organizations moved to a higher tier, no organization received lower limits than before, and no action was required.

To refresh the document, she can read her organization's tier and current limits in the Claude Console at platform.claude.com/settings/limits and replace the outdated figures with those.